**`actor` on `ccr_agent_proxy_provisioning_link_enabled`**

The `actor` field of the `ccr_agent_proxy_provisioning_link_enabled` activity, in the Compliance API feed at `GET /v1/compliance/activities`, is the organization owner who enabled a submitted credential. It is not the teammate who supplied that credential through the provisioning link, a one-time link for adding a credential to a Claude Code agent proxy profile. The submitter is the actor on the prior `ccr_agent_proxy_provisioning_link_submitted` event, so identifying both people takes both activities.